A crossword app validates a year of puzzles with an agent, and its Python listener needs exit rules. Breaking on every idle leaves early, and breaking on none hangs.

With Claude Managed Agents (beta), the agent can start workflow runs, background executions of a program that runs many agents. Keep unfinished runs in an `open_runs` dict, added on `workflow_run.created` and removed on `workflow_run.status_ended`. These branches go inside `match event.type`:

```python
case "session.status_idle":
    stop_reason = event.stop_reason
    match stop_reason.type:
        case "end_turn":
            if not open_runs:
                break
        case "requires_action":
            pass
        case _:
            print(f"Session idle: {stop_reason.type}")
            break
case "session.status_terminated":
    break
```

`end_turn` exits only with no run open, and `requires_action` keeps reading. Other reasons, such as `budget_reached`, `retries_exhausted`, or `refusal`, are printed before the exit and need handling in the app's own code. The exit on `retries_exhausted` happens even if the server is about to start another turn.